Your Anthropic account team is the contact for requesting access to self-hosted Claude Managed Agents. Not everyone has to make that request: when a Claude Console organization already has access, its members sign in to the Claude Console at https://platform.claude.com and switch to that organization instead.